Generating CAD variants for a trade study draws on conversation, documents and a live connection. In conversation, the engineer names the parameters to vary and their ranges, and states constraints, which the trade study definition also supplies. On the document side, M365 holds prior variants and results, while targets and criteria come from either an M365 document or the `trade-study-report` definition. The live connection reaches the base model open in desktop Fusion. Together these make up the inputs of design-space-explore, a skill in the Claude for Manufacturing plugin.